An organization on Claude Enterprise may want its own key to protect conversations, the files attached to chats and projects, and the skills and plugins within chat content. The same protection reaches backups and snapshots, and chats on web, Claude Desktop and mobile in the unified Claude experience (chat and Cowork combined). The feature that provides this is customer-managed encryption keys, or CMEK. For connector-provided skills, the cached lists and saved approvals are left outside the customer's key.